A recipe publisher's agent was supposed to save a draft. Instead the characters "ctrl+s" appeared at the end of the ingredient list, because the developer's handler treats all keyboard requests as words to enter.

The computer use toolset (`computer_toolset_20260801`) on the Claude API, here with Claude Opus 5.5, separates two keyboard members, both with a `text` parameter. `type` enters the string literally at the current keyboard focus, which suits "200 g flour". `key` reads `text` as a key or a `+`-joined combination to press, such as `"Return"`, `"ctrl+s"`, or `"alt+Tab"`. It also accepts an optional `repeat` from 1 to 100, defaulting to 1. The handler needs a separate branch for each. The save request looks like this:

```json
{
  "type": "tool_use",
  "id": "toolu_...",
  "name": "key",
  "toolset_name": "computer",
  "input": { "text": "ctrl+s" }
}
```